**To route Claude traffic through the US on Google Cloud, do I prefix the model ID, something like `us.claude-sonnet-5`?**

Leave the model ID as `claude-sonnet-5`. On Claude Models on Google Cloud (Google managed), the endpoint type (global, multi-region or regional) comes from the region value that you give the SDK client when you create it. This Python client uses the US multi-region endpoint:

```python
from anthropic import AnthropicVertex

project_id = "MY_PROJECT_ID"
client = AnthropicVertex(project_id=project_id, region="us")
```

A cURL request has no client object, so the choice appears in two parts of the URL: the host and the `locations` segment. The host for the US multi-region endpoint is `aiplatform.us.rep.googleapis.com`.